`@claude review` is a comment that starts a Code Review review on a GitHub pull request:

```
@claude review
```

Someone with write access to the repository can post it. After Code Review, Claude's review feature for Team and Enterprise plans, is turned on, an Owner can change each repository's setting for when reviews run, and the comment works whichever option is set.